`commerce-evals` and `commerce-merchant-operations` are skills in commerce-builder, the Claude Code plugin from Anthropic's anthropics/commerce-agents repository. `commerce-evals` holds rules for the case shape, the scorers, hostile fixtures, and the run pattern. `commerce-merchant-operations` holds rules for staged changes, guardrails, host approval, metrics from tool results, and marketplace scoping. Like the plugin's other skills, each loads when a conversation matches its description.